An audit of an Anthropic Cookbook notebook needs reference templates and good/bad examples to compare against: for introductions that lead with a problem and state Terminal Learning Objectives (TLOs) and Enabling Learning Objectives (ELOs), for setup and prerequisites, for the structure of the core content, and for conclusions that return to those objectives. The canonical versions are kept in `style_guide.md`. For that reason the cookbook-audit skill of anthropics/claude-cookbooks marks one instruction as IMPORTANT: always read that file before starting the audit.